Zoom webhooks are what the Zoom plugin's rate-limits reference (in Anthropic's knowledge-work-plugins repository) recommends in place of polling. A webhook has Zoom send events to the app's own endpoint. The example handler listens on `POST /webhook`, acts on the `meeting.started` event, and replies with status 200:

```javascript
app.post('/webhook', (req, res) => {
  const event = req.body;
  if (event.event === 'meeting.started') {
    handleMeetingStarted(event.payload);
  }
  res.status(200).send();
});
```

Polling for meetings every minute is discouraged because it uses API quota.